Provisioning automation that adjusts both the batch limits and one model group's limits for a Claude workspace needs two calls, because each call covers one rate limit group. That same automation has no way to lift the limits of the organization itself, which go through a separate request for higher limits. The call that does the workspace-level work, setting or clearing overrides, is Set Workspace Rate Limits in the Rate Limits API, part of Claude Platform's Admin API. It can't be used on Claude Platform on AWS.